**Choosing values for the optional `compaction_control` fields**

The tool runner in the Anthropic Python SDK (`client.beta.messages.tool_runner`) can compress an agent's conversation history into a summary when given a `compaction_control` parameter with `"enabled": True`. This guide covers the three optional settings as described in the Claude Cookbook tutorial of November 24, 2025. It applies to SDK-based compaction only. A project on Opus 4.6 is advised to use server-side compaction, unless it wants a different, cheaper model to do the summarizing.

**When should compaction trigger?** `context_token_threshold` is the token count that sets it off. Leaving the field out gives the default of 100,000. A workflow made of many short, sequential items can go far lower. The tutorial's support-ticket agent uses 5,000, so that compaction fires on its own after several tickets. At that setting Claude keeps completion summaries (tickets resolved, categories, outcomes), drops detailed tool results such as full knowledge base articles and drafted response text, and starts fresh on the next batch. A human support agent works the same way, resolving a case, noting it briefly and moving on.

**Which model writes the summary?** By default the main model, the one running the task, also summarizes. Set `model` inside `compaction_control` to hand the job to another one. This field is the way to use a cheaper summarizer.

**What should the summary contain?** `summary_prompt` supplies a custom prompt for generating summaries. Provide one when the workflow has particular details that the summary should carry forward, such as each ticket's category and priority.

An application with no special needs in these three areas can pass `{"enabled": True}` alone and accept the defaults.